Before a conference demo, Yuki enlarges the chat text in VS Code so that the back row can read it. Parts of the Claude Code extension stay small, and each time she tries another size she reloads the window to see the result.

She is on a release from before this was improved. Claude Code 2.0.35 (November 6, 2025) made the VS Code extension respect the `chat.fontSize` and `chat.fontFamily` settings throughout its entire UI. The same change applied font changes immediately, without requiring a reload.

After updating to 2.0.35 or later, Yuki raises `chat.fontSize` for larger text and sets `chat.fontFamily` to a typeface that projects well. She can adjust either value while standing at the podium and see the Claude Code extension change right away, with no reload between attempts.